**`directoryRead`**

`directoryRead` is an optional setting in a server's declaration of the Model Context Protocol (MCP) Skills extension. It indicates whether the server supports `resources/directory/read`, and it defaults to `false`. An empty extension object signals Skills support without directory reading. A server on protocol revision `2026-07-28` or later that does support the method declares:

```json
{
  "capabilities": {
    "resources": {},
    "extensions": {
      "io.modelcontextprotocol/skills": {
        "directoryRead": true
      }
    }
  }
}
```